A signal audit workbook built by Claude Opus 5.5 shows which screening criteria, such as interview scores in a hiring pipeline, actually predict success, using the CSV or XLSX export you attached. Verify it before you change any screening step because of what it says. Choose a single figure from the audit, for example the success rate behind your strongest signal, then go back to the raw rows of your export and recount that number yourself.